**Q: We're a Medicaid plan onboarding to the anthropics/healthcare fraud-detection skill. How do its NCCI checks know to use the Medicaid edits, and where does our state's coverage policy come from?**

A: The routing comes from the `lob` argument, not from any per-claim column in your data. That argument sends the skill's NCCI detectors, D1, D2 and D11, to the Medicaid MUE/PTP tables. State-specific Medicaid coverage policy is handled differently. According to the skill's LOAD-CLAIMS guide, material such as state plan amendments and fee schedules is a per-customer feed, and the skill does not ingest it from a public source.